**Turning MCP off in a HIPAA-oriented Claude Code deployment**

To switch MCP off for Claude Code, an organization can place a file named `managed-mcp.json` next to its `managed-settings.json`. The `mcpServers` key has to stay in that file and should not be removed during editing. A sample for this purpose is provided as `managed-mcp-hipaa.json`, one of the two files in the HIPAA settings example of the anthropics/claude-code repository on GitHub.